# Onboarding a payer's claims in the fraud-detection skill

The healthcare plugin in the GitHub repository anthropics/healthcare includes a fraud-detection skill whose deterministic detectors scan insurance claims. Each payer keeps claims in its own format, so the data has to be translated into a shape the detectors know before they can run. The guide for this translation is `LOAD-CLAIMS.md`. Claude follows it in two situations: when step 1 of the skill's `SKILL.md` finds no claims database yet, or when the user points at raw claims data.

This work happens once per payer. Claude writes an ingest that can be run again, validates it, and returns the path of a `.duckdb` file for the detection sweep to read. The guide divides the labor in one sentence: "The LLM does the mapping; detection stays deterministic."

The target of the translation is the canonical schema, which the guide calls the contract and tells Claude to read first. It lives at `${CLAUDE_PLUGIN_ROOT}/skills/fraud-detection/claims-schema.sql` and defines six tables: `claims`, `claim_lines`, `claim_dx`, `members`, `enrollment` and `inpatient_stays`.

Two files carry the translation. The first is `mapping.md`, written to `~/.claude/data/healthcare/fraud-detection/ingest/<payer>/`. For every canonical column it states the expression that fills the column from the payer's data, or `NULL — not present in source`. The user reviews and signs off on it before any converter is written, and this approval is the design review. Setting `$CLAUDE_HEALTHCARE_DATA` replaces the parent directory `~/.claude/data/healthcare`.

The second file is the converter in the same folder, `ingest.sql`, or a `.js` file for X12 and FHIR data. It loads into `~/.claude/data/healthcare/fraud-detection/data-cache/corpus.duckdb`. Applying `claims-schema.sql` to that database comes first, so that the tables already exist with the right types when rows arrive.